Can a spend limit be priced in euros, or attached to an agent session that began without one? In Claude Managed Agents, available under the `managed-agents-2026-04-01` beta, neither is possible. The limit accepts just one `currency` value, `"USD"`, and a session receives it solely through the creating call to `POST https://api.anthropic.com/v1/sessions`. What counts against the limit is list cost, as the field name `max_list_cost` shows. These restrictions describe the session `budget`, whose `amount` is a string in cents, so `"2500"` caps the session at $25.00.